**How does a Ruby session call carry both an agent ID and its version?**

A bare ID string has no room for a version number, so Ruby code that states both uses a small hash. An agent object in Claude Managed Agents exposes the two values as `agent.id` and `agent.version`. They go under the keys `id` and `version`, and a third key, `type: "agent"`, completes the structure:

```ruby
agent_ref = {type: "agent", id: agent.id, version: agent.version}
```

This three-key value is the typed hash form of the `agent` parameter, and it is passed as `agent: agent_ref` to `client.beta.sessions.create`.